**When Claude won't let a card be deleted**

Two situations block deleting a card from a Claude Pro, Max, or Ultra subscription bought on the web: the card is the current default, or it is still in use by the subscription or an unpaid invoice. For a default card, set a different card as default first. Once neither block applies, go to Settings > Billing, open the card's three-dot More actions menu, and pick "Remove".